**resolVI**

resolVI is a semi-supervised method in scvi-tools that learns cell type assignments and spatially-aware representations directly from spatial data. It can optionally use initial cell type predictions, for example ones obtained from a reference. The scvi-tools skill in Anthropic's bio-research plugin adds a note about its location in the package: resolVI is in `scvi.external`, not `scvi.model`, so the class is written as follows.

```python
scvi.external.RESOLVI
```